`anthropic-version` is an optional string header on the Claude API's List Federation Rule Workspaces endpoint, which lists the workspaces where a federation rule is enabled. The example request for this endpoint sets it to `2026-10-21`, passed to curl as follows:

```bash
-H 'anthropic-version: 2026-10-21'
```

Because the header is optional, the endpoint does not require it to be present.